**We're putting the same Claude agent behind a phone number and in a chat widget. I assumed total response time is the goal for both. Is it?**

The two products call for different metrics. Anthropic's latency optimization cookbook for the Claude API works through this case with a fictional insurer, Acme Insurance, which runs one agent in both places. The phone line is a conversational voice agent, and the caller hears silence until it responds, so Acme optimizes time to first token (TTFT), the wait before any response appears. The chat agent is tuned for time to last token (TTLT), the time to get the entire final response. A chat app can show that the agent is working while it thinks, and the user expects a full result, which makes a slightly longer wait acceptable. These targets are Acme's, and yours depend on your product and users.